The most generous byte limit among Claude Tag Bundle credential fields is 65,536, eight times the 8,192 bytes allowed for a `password` or a header's `value`. A value past that size gets a `400` lacking any error code from the Claude Tag API (beta, Claude Enterprise organizations only). Two fields share the figure. One is `private_key`, on `oauth2_jwt_bearer` credentials, and the other is `key`, the secret of a `gcp_service_account_key` credential.